**Q: Setup for the second install ran without errors. That's enough to start moving hosts in our Claude Enterprise MCP tunnel certificate option change, right?**

A clean run isn't the checkpoint. The change has two phases: adding the second install with the new certificate option, then removing the first install. You continue to the second phase only when the second install passes the tool call test on the setup page. Run that test now. Once it passes, move any added Docker Compose hosts to the second install, remove the first install unless you already removed it early, and add back the hosts that you took down in the first phase. Until the test passes, hold off on all three.